**Do I have to give up my own Claude account now that I've been invited to my company's Team plan on the same email?**

No, not unless an admin has claimed your account, which can only happen on Enterprise. Your personal account (the one you signed up for yourself) and your organization account (the one that comes with the Team or Enterprise plan) can live on one email address. When you join, choose Keep both accounts, and the personal account stays active with nothing changed. To switch between the two, click your initials or name in the lower left corner. If you decide later that you want to move the personal account into the organization, you can do that from Settings > Account.